**Q: Starting a brand-new app here, with nothing configured in RevenueCat yet. Is there something in the Claude Code plugin that can do the whole setup instead of me going piece by piece?**

The RevenueCat plugin's Project Bootstrap agent is built for this. It automates full project setup from scratch. You tell it your platforms and your monetization model, and it creates the apps, products, entitlements, and offerings in the correct dependency order.

A plain request in Claude Code launches it, for example:

```
help me set up RevenueCat from scratch
```

Project Bootstrap is one of the plugin's three specialized agents for more involved tasks. The other two are Troubleshooting and Paywall Builder.